The `bedrock-mantle` endpoint of Claude in Amazon Bedrock serves Claude through the Messages API at the path `/anthropic/v1/messages`. Several Claude Platform features work on this endpoint: prompt caching, thinking, citations, and structured outputs. Resumable Messages is supported as well, but it is in beta. To check a feature outside these highlights, find its documentation page through Features overview and read the Availability section, which refers to this endpoint as Amazon Bedrock.